The beta header `thinking-token-count-2026-05-13` has a consequence for code that assembles content blocks from a Claude API stream on its own. Its `thinking_delta` events, which carry `estimated_tokens`, can also occur within a `redacted_thinking` block. That block type holds encrypted data for reasoning that was redacted for safety, arrives whole in `content_block_start`, and has no text field. A custom assembler therefore has to accept these events for such a block even though there's no text field to append to.